To get Claude 4.6 and later models or Claude Haiku 4.5 to approach a type of problem in a particular way while they think, demonstrate that approach in the prompt. State a problem, describe the method that should be used, then give the answer that should result, and repeat this for more than one case. The technique is called multishot prompting with worked examples, and it shapes the reasoning in Claude's own thinking blocks.